**Restrict: the default for guest channels in Claude Tag**

Restrict is the default option of Claude Tag's "Allow Claude to respond to guests" setting. While Restrict is selected, Claude is blocked entirely from Slack channels that include Slack guests. The other two options, Channel only and Allow, both let Claude reply in those channels, with different levels of access. Claude Tag, which lets a team tag @Claude in Slack to take on tasks, is available in beta on Team and Enterprise plans.